**What does `runner-scaffold.mjs` check that my own runner might not?**

*We'd prefer our in-house eval runner over `runner-scaffold.mjs` for tuning a Claude app. Do we lose any built-in safeguards?*

You take on two checks that the `runner-scaffold.mjs` eval runner scaffold asserts by default. One concerns what served the requests: the `model` value is read from the response rather than from your config, because silent server-side substitution invalidates every comparison. The other concerns retries: they back off with jitter and are counted instead of being absorbed. With a user-supplied runner, do both separately before round 1 of hill-climbing on the eval. Run one smoke case and read `model` from its response, then confirm how your runner retries requests and that it counts them.